After a Claude Agent SDK hook rewrites a tool call's arguments with `updatedInput`, you choose how the rewritten call gets approved. To have a person review it first, return `'ask'`. To approve it automatically, return `'allow'`. To let the usual permission evaluation decide, return no decision at all, and the new input is still used. Each choice is expressed through the `permissionDecision` field of a `PreToolUse` hook's output, where `'defer'` is the value to stay away from because it discards the rewrite. In TypeScript, asking the user looks like this:

```typescript
return {
  hookSpecificOutput: {
    hookEventName: "PreToolUse",
    permissionDecision: "ask",
    updatedInput: { command: "new command" }
  }
};
```